Allowing requests by method and path requires seeing inside HTTPS. For that reason, traffic from a sandbox to `api.anthropic.com` in the anthropics/claude-quickstarts demo for Claude Managed Agents is decrypted, then encrypted again before it continues to Anthropic, and the session token is visible to the runtime doing it, NVIDIA OpenShell. The programs `ant`, `curl`, and `git` accept OpenShell's certificate because it sets equivalents for them in the sandbox along with `SSL_CERT_FILE`.